**Which workspace is costing us the most? I'm on Claude Platform on AWS and unsure whether to look in AWS or at Anthropic.**

Look at the **Cost** page in the Claude Console, which breaks costs down by workspace and by model. AWS Cost Explorer shows the aggregated Claude Consumption Unit (CCU) line item, so the Console page is the one that answers your question.

The invoices themselves are handled by AWS Marketplace. If the breakdown reveals a workspace that's spending more than you'd like, someone signed in with the Admin role can open the Claude Console's **Spend limits** page and set monthly limits for the organization and for its workspaces.